**Status of a cleared message in the `messages` array**

A cleared message is a turn-scoped `role: "system"` message (`clear_at: "next_user_message"`, beta header `mid-conversation-system-clear-at-2026-08-21`) that has a later user message after it. It no longer renders, but the Claude Messages API still counts it as conversation history, so every later request must carry it unchanged. Three edits are ruled out: removing it, altering when it clears, and regenerating its text from current state, for example with a new timestamp or token count. On models with preserved thinking, such an edit causes all thinking blocks after it to fail the prefix check, and the API can answer with a 400 error.